Hiroshi tests a family calendar app on many simulated iPhones and iPads, and his Mac has memory to spare. He is tired of opening a menu on each device to re-enable background features one simulator at a time.

One setting covers them all. Claude Code Desktop (v19.28495.0 or later) can switch off unused iOS services, such as iCloud and push notifications, to save memory when it boots a simulator. To turn on every service in all simulators, he opens **Settings > Code** or **Settings > Claude Code** in the desktop app, whichever he sees, and turns off the **Save simulator memory** toggle.

For a single simulator, **Turn all on** under **Device > iOS services** remains the narrower choice. Both options belong to the iOS Simulator pane feature, which is in public beta on macOS.